Halfway through uncommitted work on a payments branch, Aisha is asked to start an authentication feature and review a pull request. Her habit is to clone the repository again for each side job.

The Claude Code CLI flag `--worktree` (short form `-w`) replaces that habit. It starts Claude in an isolated git worktree, a separate working directory for the same repository, at `<repo>/.claude/worktrees/<name>`:

```bash
claude -w feature-auth
```

This session works in `<repo>/.claude/worktrees/feature-auth`. If she gives no name, Claude Code generates one.

For the review, she passes `#<number>`, a GitHub pull request URL, or a GitLab merge request URL. Claude Code fetches that pull request or merge request from `origin` and branches the worktree from it:

```bash
claude -w "#123"
```